Enterprise organizations that use Claude and want third-party skills and plugins checked automatically for malicious content got a way to do so in August 2026. Anthropic's Claude changelog entry of August 6, 2026 introduced this capability in beta for Enterprise plans. The feature is skill and plugin security scanning, and its entry carries the heading "Scan skills and plugins for malicious content on Enterprise plans."